**Can I generate a Plugins API key myself in Claude Console?**

*I have Console access and have made keys there before, so I planned to do the same for a plugin publishing script. Our company's plugins live in Claude Enterprise.*

You need to go to your Claude Enterprise organization's primary owner, who creates the scoped key. Plugins API endpoints require an Enterprise Admin API key. The API is available to Claude Enterprise organizations only: it is not available to Claude Platform (Claude Console) organizations or to organizations with HIPAA readiness enabled.

Tell the primary owner which scopes the script needs. `GET` endpoints accept `read:plugins`, while `POST` and `DELETE` endpoints accept `write:plugins`, and some endpoints also accept other scopes. Publishing uses `POST`, so `write:plugins` is the scope to request for uploads.